Will last week's chats move under your key once it is active at Anthropic? They will not. Prior chats, along with earlier files and sessions, remain encrypted under Anthropic's key, and no re-encryption takes place. Only what gets written from the time your key takes effect onward falls under it. This forward-only behavior is part of how customer-managed encryption keys (CMEK) work, so expect a dividing line between existing data and new data.